**Which part of the Anthropic PHP client handles credential storage for Claude Managed Agents? I looked under agents and sessions and found nothing.**

Look under `$client->beta->vaults`. A vault is the Managed Agents container for credentials, such as OAuth tokens for MCP servers, and it has its own group of calls in the SDK's beta namespace. `create` makes a vault and `archive` archives one by its ID:

```php
$vault = $client->beta->vaults->create(
    displayName: 'Alice',
    metadata: ['external_user_id' => 'usr_abc123'],
);

$client->beta->vaults->archive($vault->id);
```

The credentials inside a vault sit one level down. `$client->beta->vaults->credentials->create` adds a credential, and `$client->beta->vaults->credentials->update` rotates one. Both take the vault's ID as the named argument `vaultID`.